Stopping a run early requires both a settled result and two certifications of it. That is the gate the math-proof plugin's siege skill places on its judge, the sub-agent that directs each round, for any round earlier than MIN_ROUNDS. In the claims ledger, the main goal has to appear as a line with status PROVED or REFUTED carrying the [GOAL] tag, as in "PROVED: [GOAL] …". Two or more PROVED lines carrying the [AUDIT] tag have to be present as well. If the ledger does not yet qualify, the judge composes another wave of queries.